**Moving fast mode fallback code to Google Cloud (Google managed)**

Before running client-side fallback or a hand-written refusal retry on Claude Models on Google Cloud (Google managed), remove one beta from the request. Fast mode works on this platform without it, while a standard-speed request carrying it is answered with a 400 error. Dropping `speed` for the retry doesn't help on its own, since the SDK middleware's retry would resend the beta. The one to remove is `fast-mode-2026-02-01`.